Mathematical proofs and technical documentation need correctly formatted equations, and a person writing either one can ask the Claude app to prepare the file. Claude can deliver the work as a LaTeX file, with the formatting and the equations properly handled. Generating LaTeX is one of the things covered by Claude's file creation feature, under which Claude builds the file itself and returns it to the user for further edits.